**Q: Is there a way to pay extra and get Claude Opus 4.7 to produce output quicker?**

That's fast mode, a research preview that delivers significantly faster output token generation at premium pricing. Support for Claude Opus 4.7 arrived on May 12, 2026.

To turn it on, send the `fast-mode-2026-02-01` beta header and include these two fields alongside the rest of your request:

```json
{
  "model": "claude-opus-4-7",
  "speed": "fast"
}
```

At that launch, pricing, rate limits, and waitlist access for Claude Opus 4.7 fast mode were the same as for Claude Opus 4.6 fast mode.